**Q: What happens when Claude Code fetches a web page that tries to hijack it?**

Anthropic lists prompt injection screening among auto mode's safety features in Claude Code. When Claude pulls content from external sources, like web pages, file contents, or tool outputs, an API-side probe checks that content for attempts to hijack Claude's behavior. If something looks like an injection attempt, a warning is added to Claude's context before the result is shared with the user. Prompt injection means an attack that tries to force the agent to deviate from the user's instructions, and this screening works alongside auto mode's check that actions match user intent.